"Be specific about frequency and volume" is a tip from Claude Academy's workflow improvement planner for Claude.ai. It applies when filling out the planning template that goes back to Claude. An entry like "monthly reports" says too little. A better entry reads: "15-page donor report, created by 5th of each month, typically takes development director 8 hours, uses data from 3 different spreadsheets." Detail of this kind helps Claude design solutions that match the organization's scale.